MCP servers and connectors are how Claude Code reaches services beyond its named integrations, which are Chrome, GitHub Actions, GitLab CI/CD, Code Review, and Claude Tag. MCP is an open standard, and its servers, along with connectors, let you connect almost anything. Examples include Linear, Notion, Google Drive, and your own internal APIs.